Each class at a language school gets a monthly allowance for essay feedback from Claude. The Python service estimates consumption by counting the words that stream past, and it has no record of why a reply ended.

Both answers are in the stream already. The Claude API's `message_delta` event carries message-level updates, which include `stop_reason` (why the reply ended) and usage information for tracking tokens. A service reading raw events from `messages.create(..., stream=True)` looks for `event.type == "message_delta"`.

With the Python SDK's `messages.stream()` helper, the SDK assembles usage itself, so the service reads it from the final message instead of collecting it from events:

```python
with client.messages.stream(
    model="claude-opus-5-6",
    max_tokens=64000,
    messages=[{"role": "user", "content": f"Give feedback on: {essay}"}]
) as stream:
    for text in stream.text_stream:
        print(text, end="", flush=True)
    final_message = stream.get_final_message()

print(final_message.stop_reason, final_message.usage.output_tokens)
```

`essay` is the student's submitted text.